Kenji supports a newsroom where reporters complain about copying a string of characters from the app into a web page just to log in. He wants them to sign in on the familiar Microsoft page without typing anything extra.

The browser flow of in-app Entra ID sign-in in Claude Desktop on 3P with Microsoft Foundry removes that step. Kenji sets `inferenceFoundryAuthFlow` to `browser` in the managed configuration, next to `inferenceFoundryTenantId` and `inferenceFoundryClientId`.

When a reporter clicks **Sign in with Microsoft**, the app opens the Microsoft sign-in page in the default browser, where the reporter signs in and approves access. The browser then shows a confirmation page, and the reporter switches back to the app. There is no code to enter.

The Entra ID app registration needs the redirect URI `http://127.0.0.1/callback` under **Mobile and desktop applications**, written with `127.0.0.1` rather than `localhost`.